Before letting junior staff draft replies with an AI tool, a head of legal asks one question: what stops boilerplate from being produced for a matter that a senior lawyer should see?

In Anthropic's Legal Productivity Plugin, the legal-response skill places a check ahead of drafting. It tells Claude, before generating any response, to evaluate whether the situation has characteristics that should not use a templated response. Those characteristics are called escalation triggers.

There are two layers. Universal triggers apply to all inquiry categories and include potential criminal liability and media attention. Category-specific triggers are defined for five kinds of inquiry: data subject requests, discovery holds, vendor questions, NDA requests and subpoenas. The check is Step 3 of the `/legal-response` workflow, coming after Claude identifies the inquiry type and loads the template.